Importing `package.json` from each package became supported in Anthropic's TypeScript Bedrock SDK on 2026-12-09, about three years after installing the package straight from GitHub was first allowed on 2023-11-21. The GitHub install path came with `@anthropic-ai/bedrock-sdk` version 0.5.0, and the `package.json` import came with version 1.3.0.